**Adding comments or updating a role from Claude**

Adding a comment and updating a role are two examples of changes Claude can make for a Reco customer, in addition to querying security data such as identities and OAuth grants. Claude therefore both reads and acts when it is connected to a Reco tenant. This ability is described in the Claude marketplace entry for the Reco connector, and it works through Reco's MCP (Model Context Protocol) server.